**I turned on server-side `fallbacks` in my Python agent, so it calls `client.beta.messages.create` now. My annotations still say `MessageParam` and `ToolResultBlockParam`. What should they be?**

Swap them for the beta versions, which come from `anthropic.types.beta` instead of `anthropic.types`. For an async tools loop on the Claude Messages API, where slow calls get a `"status": "running"` result first, the import is:

```python
from anthropic.types.beta import (
    BetaContentBlock,
    BetaMessageParam,
    BetaToolResultBlockParam,
    BetaToolUnionParam,
)
```

`ToolUnionParam` becomes `BetaToolUnionParam`, `MessageParam` becomes `BetaMessageParam`, `ToolResultBlockParam` becomes `BetaToolResultBlockParam`, and `ContentBlock` becomes `BetaContentBlock`. These Python types have `status` and the wait tool too, so the loop's logic stays the same. Send the beta header for `fallbacks`; async tools need no header of their own.